**The discount nobody agreed to**

"Hi Dana — we've missed you. Here's 20% off your next service." If the owner never approved 20%, this message still binds the business once it arrives, and the owner finds out when the customer redeems it. A churn problem has become a margin problem. To avoid that outcome, Anthropic's Small Business plugin uses its review-reputation skill to direct Claude to learn first whether the owner wants an offer, a plain note or a personal call, and to keep the draft within that choice.